Imagine your organization already has a Claude Enterprise MCP tunnel and you deploy it once more with Docker Compose. A member asks Claude to use a connector's tool, but the new deployment's proxy logs no success for it. Ask the member to make the call again, and keep going. For another install of an existing tunnel, testing ends only when that specific install's `mcp-proxy` log contains `request completed` with a status of `200` or `202`.